A cheat sheet taped to a monitor is how a ferry operator's engineer plans to stop mistyping object names for the crew-rostering agent. The Kubernetes deployment of self-hosted Claude Managed Agents began at 0.15.0 or earlier and sets `earlierNames: true` in the server values file, which preserves the old `cma-onprem` names. Standard commands use the newer names, so most entries replace `cma-server` with `cma-onprem`:

* Server Deployment and Service: `cma-server` is `cma-onprem`.
* Migration Job: `cma-server-migrate` is `cma-onprem-migrate`.
* Each environment's Job: `cma-server-environment-<name>` is `cma-onprem-environment-<name>`.
* Database password Secret: `cma-server-db` is `cma-onprem-db`.
* Inference provider credential Secret: `cma-server-upstream` is `cma-onprem-upstream`.

The sheet needs one irregular entry: `cma-server-keys`, the Secret for the server API key and encryption key, is `cma-onprem-server`. The `cma-server` namespace and the `cma-server-image` image aren't translated at all.